Purchasing has picked a vendor for the coating step, and the estimator now has to put that cost into the customer's quote in a way she can defend later.

Anthropic's claude-for-manufacturing plugin covers the handoff in its supplier-bid contract. The buyer's choice is stored as a selection record. When that record has `decision: award` for the quote line's operation, the `quote-build` skill prices the outside-processing line from the awarded break, meaning the awarded quantity and unit price. It cites the supplier, `bid_ref`, `received_at`, `decided_by` and `decided_at`, and it passes the production lead time to the date check.

In the contract's black oxide example, a 200-piece line would be priced from this break awarded to Example Finishing, decided by Dana Whitfield:

```yaml
- { quantity: 200, uom: each, unit_price: 2.20, currency: USD }
```

The lead time passed along is "5 working days from receipt of parts."